`/var/log/claude-otlp/logs.jsonl` is the file that the `file/claude` exporter, a file exporter entry in the OpenTelemetry Collector's configuration, fills with logs from Claude Desktop on third-party (3P). After adding the exporter to the logs pipeline, restart the collector. The file then gains lines of OTLP JSON, the JSON encoding of the OpenTelemetry protocol, once someone runs a task or a Code session.